An `enforcement_status` of `unrestricted` with nothing in `enforcement_actions` says that a user profile shows no open restriction or ban from Anthropic. On one platform, those values can appear even while an action is open, although a profile there can also display its open action. That platform is Claude Platform on AWS, where the enforcement fields shouldn't be trusted to report actions.